A data engineer at a logistics company has drafted instructions telling an analytics agent what it must know and how to run queries. She still has a pile of table pointers and troubleshooting notes with no obvious home, and she wants a model for where they go.

Anthropic's article "How Anthropic enables self-service data analytics with Claude," dated June 3, 2026, offers one in its appendix: a basic template for how Anthropic creates the majority of its skills, written as instructions for warehouse querying. After "PART 1: MUST KNOW" and "PART 2: HOW TO DO," the template closes with "PART 3: DATA REFERENCES & RESOURCES." That last part holds two sections. Knowledge Base Navigation maps each business domain to its reference file, and the Troubleshooting Guide covers missing information and field naming gotchas. Her pointers belong in the first and her notes in the second.